`oidc.scope_on_refresh: true`, available in Claude apps gateway v2.1.260 or later, makes the refresh request ask the identity provider (IdP) for the `openid` scope again. Some IdPs, such as Okta, return an id_token on refresh only when asked, and a missing id_token can keep sessions from renewing. The key doesn't change PingFederate's behavior. There, enable **Return ID Token On Refresh Grant** under **Applications > OAuth > OpenID Connect Policy Management** instead. Raising `session.ttl_hours` works as a stopgap, but it carries a deprovisioning tradeoff.